After Claude finishes a competitor overview, Graham, a marketing lead, wants his director to see it. He hunts for a way to send her the entire working session, with all its steps, and finds nothing.

He isn't missing a setting. In Claude Cowork, where Claude carries out multi-step tasks on paid plans, session sharing is not yet available. A session, meaning the run of work on a task, can't be shared with others. What Graham can share is an individual artifact, one of the pieces of output created during the session.

So he picks the artifact containing the competitor overview and shares that with his director. If she also needs a second artifact from the same Cowork session, he shares that one individually as well, since the session as a whole can't be passed along.